**Decision guide: does a question fall within Aura's scope?**

The Claude marketplace carries a plugin named Aura, whose page at claude.com/marketplace/plugins/aura presents it as offering company intelligence and workforce analytics. To judge whether a research question suits it, compare the question with the capabilities that the marketplace listing claims and with the six tools, or named operations, that it lists. The pairings below are drawn from the wording of the tool names.

**Is the question about locating a company?** Searching company databases is the first capability that Aura's listing claims. The tool name closest to that task is `find_companies`.

**Does it ask how a company is organized?** Exploring corporate structures is also claimed, and `get_company_subsidiaries` is the tool whose name mentions subsidiaries, the companies that a parent company owns or controls.

**Does it concern the size of a workforce over time?** Aura is described as letting users analyze employee headcount trends and follow rates of hiring and attrition (employees leaving). Among the tools, `get_monthly_headcount` and `analyze_employee_growth` have names that address staff numbers and their change.

**Is the subject the makeup of a workforce?** Two tool names point to ways of dividing employees into groups: `breakdown_by_job_function` and `analyze_seniority_levels`.

**Does it compare one industry with another?** The listing states that users can benchmark workforce metrics across industries, although none of the six tool names contains the word "benchmark" or "industry".

A question that earns a yes to any of these five checks matches something that Aura's marketplace listing names.